**`ANTHROPIC_WORK_SECRET_FILE` and `ant` 1.32.0**

`ANTHROPIC_WORK_SECRET_FILE` is where the `ant` CLI reads a work item's secret payload from. Release 1.32.0 is the first version of `ant` to support it, and also the first to run without an environment key, the credential created in the Console for an environment. These two abilities are the reason the worker in the Kubernetes recipe for Claude Managed Agents self-hosted sandboxes requires `ant` 1.32.0 or later. With an earlier release built into the image, the worker refuses to start.